**Q: Claude Messages API cache diagnostics gave me `messages_changed`. Of course the messages changed, since I add a new turn each time. What is it complaining about?**

It isn't flagging the new turn. The `cache_miss_reason` type `messages_changed` is reported when the `messages` array differs from the previous request's in an earlier entry, instead of only having entries appended at the end. Something in the existing history is no longer the same as it was in the request named by `diagnostics.previous_message_id`.

The type also rules out other causes: it means that `model`, `system` and `tools` all match the previous request's. Compare the earlier entries of the two `messages` arrays to find the difference. The accompanying `cache_missed_input_tokens` field approximates how many input tokens would otherwise have been read from cache.